Retries are one of the conditions that a system creating large numbers of Zoom meetings has to survive. The Zoom plugin in Anthropic's knowledge-work-plugins repository answers with a rule that every meeting-creation request carry an idempotency key, an identifier marking repeats of one request. Alongside it, the plugin keeps the plane that issues commands apart from the plane that handles events. Both are core rules of its High-Volume Meeting Platform pattern.